Less researcher burnout, more time for actual science and a quick return on investment are the benefits claimed for AI-assisted scientific writing when it is done well. The work can begin with a small team, and it speeds up existing workflows while leaving scientific judgment unchanged. For these reasons, tools that convert clinical findings, study protocols and research data into structured documents, ranging from regulatory submissions to research reports, are described as an ideal first investment in Anthropic's Enterprise AI Transformation Guide for Life Sciences.